When Claude seems to ignore freshly saved guidance in a Slack thread, check whether the thread was already running before the save, since such a thread holds on to the earlier text. New threads get the change immediately, and the channel's top level gets it with the next channel message, as Claude replaces the channel's session. Asking Claude in a new thread to repeat its admin instructions shows what it has. This timing follows the rule for Claude Tag custom instructions: only sessions started after the save use them.